Suggested edits to an AI policy have to be based on the real text, because the commitments recorded in the ai-governance-legal plugin's CLAUDE.md config file are only a summary of it. The authoritative text is the AI or acceptable use policy document itself, whose location is stored in the config's `## Outputs` section. For that reason Claude is instructed to open the document at that path when running policy-monitor, the drift-checking skill in Anthropic's claude-for-legal GitHub repository.